To influence what a Claude 3-era model wrote in its reply, a developer using Anthropic's API could supply text for Claude's side of the conversation. The method was to include a message with the `"assistant"` role and put the desired text in that message's `content` parameter. Claude's output was then shaped or guided by the supplied text. The July 2, 2024 Claude Cookbook guide on retrieval augmented generation refers to this as pre-filling Claude's response.